System defaults are what an `mcp_toolset` falls back on when it has neither `default_config` (settings for the whole set) nor `configs` (settings for individual tools). In the beta MCP connector of the Claude Messages API, those defaults are `enabled: true` and `defer_loading: false`. The toolset below therefore turns on every tool of the Model Context Protocol (MCP) server and defers none, meaning that no tool description is held back from the model at the start:

```json
{
  "type": "mcp_toolset",
  "mcp_server_name": "google-calendar-mcp"
}
```